After a reorganization at a travel booking company, IT manager Amara has three chores. She must inspect the mobile team's centrally managed Claude Code settings, give a new data team settings of its own, and clear out those of a team that was dissolved.

Each team here is an RBAC Group, a group that the organization's members belong to. The Claude API's beta Organization endpoints handle a group's Claude Code managed settings on one path with three methods:

```
GET    /v1/organizations/claude_code/managed_settings/rbac_groups/{rbac_group_id}
POST   /v1/organizations/claude_code/managed_settings/rbac_groups/{rbac_group_id}
DELETE /v1/organizations/claude_code/managed_settings/rbac_groups/{rbac_group_id}
```

`GET` retrieves the mobile team's settings. `POST` creates settings for the data team, and it would replace them if the group already had some. `DELETE` deletes the dissolved team's settings and has a second effect: it also removes that group from `rbac_group_order`, so Amara needs no separate edit to the order.